# How to review changes and open a pull request in a Claude Code cloud session

A Claude Code cloud session is one that runs on cloud infrastructure, started for example from claude.ai/code. When Claude reaches a stopping point it pushes a branch to GitHub, and you review that branch inside the session.

**1. Find the Changes card.** It sits in the panel next to the chat. Once Claude has pushed to a branch, the card displays a count of lines added and removed over the whole session, such as `+42 -18`.

When the panel is not visible, look in the session's title bar for **Activity panel** or **Show session rail** and click whichever is there. With neither button on screen, open the **⋯** menu in the title bar, choose **View options** or **More > View options**, and then choose **Show session rail**.

**2. Open the diff.** Click the line counts on the card.

**3. Comment on specific lines.** Move the pointer over a line, and a **+** appears next to its line number. Click it, write your feedback in the comment box, and press Enter. Claude receives the comments with the next message you send in the chat, and each one arrives with its location in the diff.

**4. Create the pull request.** Back on the **Changes** card, click **Create PR**, and Claude Code opens a pull request with a title and description that it generates. For a draft, right-click **Create PR** and select **Create draft PR**. That choice only switches what the button does, so click the button afterward to create the draft.